**Q: Sonnet 5 launch pricing?**

Claude Sonnet 5 launched at introductory pricing of $2 per million input tokens and $10 per million output tokens. Anthropic set those rates to run through August 31.

Tokens are the units in which text is counted and priced. Input tokens cover what you send to the model, and output tokens cover what it generates. At the introductory rates, a workload with one million input tokens and 200,000 output tokens would cost $2 for input and $2 for output, $4 in total. Since Anthropic labeled these prices introductory, they apply to Sonnet 5 for the period ending August 31.